A technology consultant was preparing a briefing for a client, a regional grocery chain. The client had noticed two ways to get Claude through Amazon Web Services (AWS) and asked what separates one from the other.

The two options are Claude Platform on AWS and Claude on Amazon Bedrock. Anthropic says the difference is who runs the service. Claude Platform on AWS runs on infrastructure that Anthropic manages. On Amazon Bedrock, AWS is the data processor.

The consultant noted one point likely to confuse the client: Claude Platform on AWS uses AWS IAM for authentication, CloudTrail for auditing, and a single AWS invoice for payment, yet Anthropic manages the infrastructure it runs on. Claude Platform on AWS is generally available, and Claude on Amazon Bedrock remains available too.